How much client code does it take to drive a dynamic workflow in Claude Managed Agents (beta)? None of it is orchestration. The agent starts each workflow run itself, and the Python or TypeScript client reads a single session event stream. Its loop notes a run's start on `workflow_run.created` and its end on `workflow_run.status_ended`. It runs permitted custom tools on `agent.custom_tool_use`, tests for completion on `session.status_idle`, and leaves on `session.status_terminated`. Those five event types are the loop's only branches.